Usage and Cost Analytics API reporting by project and project tag serves four jobs in a Claude Enterprise organization. It charges project work back to a cost center, a client-matter number or another code. It reveals which claude.ai projects cost the most. It narrows the numbers to a single project or a single code. It also feeds each project's usage and cost into the organization's own systems. The feature is in beta, and a project tag is a key-value label that the organization puts on a project.